An eval suite for a shopping or merchant agent that checks for a UI component, a skill load, a gate, a disclosure, or a memory write also needs a case, in the same niche, where that thing is absent. Likewise, alongside any refusal case sits one in which the agent should serve the request. The commerce-evals skill in the GitHub repository anthropics/commerce-agents states this pairing as the rule "every positive has a negative."